**Q: Does Enterprise Frontier Safeguards stack with every other Anthropic access program?**

No. Some Anthropic access programs can't be combined with Enterprise Frontier Safeguards (EFS, in beta). One that can is the Cyber Verification Program. For everything else, list the programs that each of your organizations uses and give that list to your Anthropic account team or to Anthropic support (https://support.claude.com/en/articles/9015913-how-to-get-support).

Do it before applying on Claude Platform, Claude Platform on AWS, or Claude Models on Google Cloud (Anthropic managed). The Verification Portal can accept an application from an organization that can't use EFS, so a successful submission doesn't show that your programs are compatible.